**Q: We keep an internal inventory of our vaults on the Claude API and want to keep it current through webhooks. Which events should we look at?**

Three vault event data types exist in the Claude API's beta webhooks:

| Object type | `type` value |
|---|---|
| `BetaWebhookVaultCreatedEventData` | `vault.created` |
| `BetaWebhookVaultArchivedEventData` | `vault.archived` |
| `BetaWebhookVaultDeletedEventData` | `vault.deleted` |

All three have the same fields next to `type`: `vault_id`, `organization_id`, `workspace_id` and `id`. The `vault_id` value is the ID of the vault that triggered the event, so use it as the key for your inventory. The plain `id` field is deprecated in favor of the field named for the resource. Events about the credentials that a vault owns are separate types with the prefix `vault_credential`.